Setup, deployment, and troubleshooting each get a specialized agent in the Domino Data Lab plugin from the Claude marketplace, and the description of every one says to use it proactively. Starting a new project, preparing environments and configurations, configuring experiment tracking, or setting up GenAI tracing falls to `domino-setup`. Deploying React, Streamlit, or Dash apps, publishing model APIs, or configuring deployments is the work of `domino-deploy`. Job failures, environment build errors, connectivity issues, and app deployment problems go to `domino-debug`.